**Which product value identifies Claude in Slack?**

Claude's product in Slack is called Claude Tag, and the beta organization Analytics reference of the Claude API identifies it with the string `"claude-tag"`. That string is one of ten choices naming publicly documented product surfaces, alongside others such as `"chat"` and `"chat_cowork_unified"`. The type that collects all ten is `BetaAnalyticsProductFilter`.